After a Claude app calls `get_quote` during an eval case, the price that comes back has to be logged in the case's transcript, `traces/<id>_rep<k>.json`. The claude-api skill's trace format does not merge the output into the call. It adds a separate turn afterwards and keeps the result as a string in `content`:

```json
[
  {"role": "tool_call", "name": "get_quote",
   "content": "{\n  \"symbol\": \"AAPL\"\n}"},
  {"role": "tool_result", "content": "{\"price\": 187.42}"}
]
```

That second turn is identified by the role `tool_result`.